**Q: The API rejects one of my MCP servers now that I'm testing Claude Sonnet 5.6. My tools also use strict schemas. What's the fix?**

For the server, rename it: the Claude Sonnet 5.6 migration checklist has you rename any MCP server that the API rejects.

Since you use strict tools, two schema steps also apply, and they're the same for structured outputs. Remove nonstandard keywords from those schemas, and add handling for output that fails your schema. All three steps are shared by every starting model, so they hold whether your Messages API code ran on Claude Sonnet 5.5, Claude Haiku 4.5, or any other covered model.